New sign-ups to a small bookkeeping assistant all hit the same oddity. In their first conversation, the app tells Claude that its notes folder doesn't exist, because nothing has been saved yet.

With the Claude memory tool enabled, a model such as `claude-opus-5-6` checks its memory directory before starting a task, so an early `view` of `/memories` is normal. On an empty store that first call is not an error, and the handler should answer it as a successful listing.

`BetaLocalFilesystemMemoryTool`, the local-filesystem implementation in the Python and TypeScript SDKs, shows the pattern. It creates the memory root before Claude's first call, then returns the list header plus one size-and-path line for the empty directory itself:

```text
Here're the files and directories up to 2 levels deep in /memories, excluding hidden items and node_modules:
{size}\t/memories
```

A custom handler can respond the same way.